Two customers asking how much pipeline Common Room touched may mean different things, since each has its own meaning for "pipeline", for "won" and for "touched by Common Room". Settling those meanings before any calculation, and restating them next to each figure, is the rule that the Common Room plugin's roi-attribution skill gives Claude. In the skill's own words, "The definitions are the deliverable."